# What a successor model keeps and what it changes

A new Claude model inherits some properties from its predecessor and resets others. Claude Opus 5.5 and Claude Sonnet 5.5, each now the previous model in its line and still served on the Claude API, show that the pattern has to be checked property by property.

**Price.** Claude Opus 5 kept the $5 / $25 per million tokens (input / output) of Claude Opus 4.8, half the cost of Claude Fable 5.1. Opus 5.5 cut that to $4 / $20, with cache reads at $0.20. The Sonnet line moved less: Sonnet 5.5 matches the $2 / $10 of Claude Sonnet 5, and the exception is cache reads, which are $0.10 on Sonnet 5.5.

**Tokenizer.** The tokenizer determines how many tokens a text counts as. Opus 5.5 reuses the one from Opus 5, and Sonnet 5.5 reuses the one from Sonnet 5. The change in the Sonnet line came earlier, when Sonnet 5 began counting about 30% more tokens than Claude Sonnet 4.6 for identical text.

**Limits.** All four models have a 1M context window and 128K maximum output.

**Purpose.** Opus 5.5 serves long-running agentic coding and knowledge work with the Opus 5 feature set. Sonnet 5 offers near-Opus quality on coding and agentic work, high-resolution vision at 2576px, and effort levels from `low` through `medium`, `high` and `xhigh` to `max`.

**Default effort.** Opus 5.5 defaults to `medium`, and Claude Opus 5.6 kept that. Sonnet 5.5 defaults to `high` with recalibrated levels, and Claude Sonnet 5.6 lowered the default to `medium`, which affects any request that leaves effort unset.